**Q: Am I right that if my Claude artifact app gets popular, I don't pay for everyone's usage?**

Yes. In its July 25, 2025 article on Claude-powered artifacts, Anthropic explains that when someone uses an AI-powered app built as an artifact in the Claude app, their API usage counts against their own subscription rather than the creator's. Anthropic puts it directly to creators: "You pay nothing for their usage." Each user authenticates with their existing Claude account, and the calls the app makes to Claude through the API on their behalf are charged to that user's subscription, not yours.